An IT manager at a city transport agency has a staff member who wants Claude to build and change the agency's maps. She wonders whether the assistant could reach material the employee cannot, and whether she could later tell who was behind a given change.

CARTO's listing in the Claude marketplace addresses both points for the CARTO MCP Server. According to CARTO, "Maps and workflows remain governed CARTO assets." Anything Claude creates or edits therefore stays under CARTO's governance. The listing also says Claude operates with the user's existing permissions, so the employee's own access defines what Claude works with. Finally, CARTO states that actions are logged and attributable to the user. If the employee asks Claude to edit a map, that action is recorded and traced back to the employee.